A customer's design team needs a planning number before its drawing is released, and the sales rep wants to send something that will not be read as an offer. The quote-build skill in the Claude for Manufacturing plugin treats a line with text specifications and no drawing as path A and changes the customer document to suit.

The document stays inside the `=== CUSTOMER QUOTE — SENDABLE ===` block, but it is titled **Budgetary estimate**, not quotation. Its assumptions carry this wording, in customer terms:

*"This is a budgetary estimate based on the written specifications you provided, for planning only. It is not an offer; we will send a firm quotation on receipt of a released drawing."*

The title and wording differ because no tolerance on the line came from a drawing, so the price cannot be firm.